Deep into rebuilding a season's statistics, an amateur football league's agent writes "I'll recalculate the standings next" and goes quiet. The standings stay stale until someone notices.

Both system prompt blocks recommended for getting Claude Fable 5.1 to finish tasks address steps that are announced and left undone. The autonomy block, which starts "You are operating autonomously.", adds a final check:

```text
Before ending your turn, check your last paragraph. If it is a plan, an analysis, a question, a list of next steps, or a promise about work you have not done ('I'll…', 'let me know when…'), do that work now with tool calls.
```

The block headed `# Delivering work` calls a decided step "something to run, not to announce." Under the autonomy block, a long context or session doesn't justify stopping. The turn ends only when the task is complete or the model is blocked on input that only the user can provide.